Oleg works in the Claude Code CLI all day and wants a small script to browse and label those terminal conversations. He assumed he would need an export step, or an agent process kept alive in the background.

The session management functions in the Claude Agent SDK for Python (`claude-agent-sdk` v0.1.51 or later) need neither. `list_sessions()`, `get_session_messages()`, `rename_session()`, `tag_session()` and `fork_session()` are pure file operations on `~/.claude/projects/`, where conversation transcripts are kept. They work whether the agent subprocess is running or not, and they see the same transcripts that the Claude Code CLI writes.

```python
from claude_agent_sdk import list_sessions, rename_session

sessions = list_sessions(directory=PROJECT_DIR)
for s in sessions:
    print(s.session_id[:8], s.summary)

rename_session(sessions[0].session_id, "Refactor notes", directory=PROJECT_DIR)
```

With `PROJECT_DIR` set to the project he works in, Oleg's script lists and renames his CLI conversations without parsing any transcript files itself.